Importer, distributor and authorized representative are three EU AI Act roles defined in the ai-inventory skill of Anthropic's ai-governance-legal plugin (claude-for-legal repository). In the skill's tests, an importer brings an AI system into the EU from a provider established outside the EU. A distributor makes an AI system available on the EU market without being the provider or importer. An authorized representative acts on behalf of a non-EU provider and is itself established in the EU. The skill tags the recorded role basis for lawyer verification against current AI Act text.